ci-weather is an agent that Anthropic's Continuous Integration team created to communicate the full picture across multiple incidents. It compiles information from each incident Slack channel, build metrics, merge queue stats and deploy lag, then posts a newsroom-style report to one public channel that anyone in the company can read. Sachin Malhotra wrote on August 18, 2026 that engineers can now consult that channel rather than pinging the CI team about whether to hold their merges or what's wrong with CI.